When a client meeting calls for a pitchbook, the preparation includes creating a target list, running comparables, and drafting the book itself. Among the ten agent templates that Anthropic provides for financial services work with Claude, the one built for these tasks is Pitch builder. Anthropic lists it under research and client coverage, next to Meeting preparer, Earnings reviewer, Model builder, and Market researcher.